# Which MCP servers have to change under SEP-2567? A decision guide

SEP-2567, "Sessionless MCP via Explicit State Handles" (created 2026-03-11, Final), removes protocol-level sessions and the `Mcp-Session-Id` header from the Model Context Protocol. Their replacement is the state handle: a server-minted ID such as `basket_id`, which a tool returns and the model passes to later calls. Servers that rely on protocol-level session state face a breaking change, and the work required varies with the kind of server.

**Does the server run over stdio and keep state for the life of its process?** Its default deployment still works. A server holding one in-memory browser instance per process keeps functioning with a client that spawns one process, and stdio never had the header. It nevertheless SHOULD NOT rely on process-lifetime state and SHOULD migrate to handles.

**Does it run over HTTP and use `Mcp-Session-Id`?** Migration is mandatory but mechanical. Key the state map by handle instead of by session, add a `create_*` tool, and give each stateful tool the handle as a parameter.

**Does it label traces, logs or rate-limit buckets with the session ID?** Choose another scope, typically the authenticated principal (bearer token subject or API key) or a request-level correlation ID. The old label was already unreliable: clients that open a session per tool call gave each event its own bucket, and clients that never resume lost the correlation at every restart.

**Is it a proxy or gateway that routes on the header?** The routing key disappears. With a stateless upstream, or one that uses handles, sticky routing is unnecessary, since the state key travels in the tool arguments and any replica can serve it from shared storage. Gateways that spawn a stdio subprocess per session are the exception and need a new correlation key.

The SEP records the design as accepted; the current MCP specification holds the authoritative requirements.